A late tool result shouldn't end your event loop. Claude Managed Agents (beta) can refuse the answer to a custom tool call when it arrives late, and a Python client can record the refusal and keep reading the stream. The function below sends the output for an allowed `agent.custom_tool_use` event, prints `error.message` on refusal and returns to the loop. The exception it catches is `anthropic.BadRequestError`.

```python
def send_result(event, result: str) -> None:
    try:
        client.beta.sessions.events.send(
            session_id,
            events=[
                {
                    "type": "user.custom_tool_result",
                    "custom_tool_use_id": event.id,
                    "content": [{"type": "text", "text": result}],
                },
            ],
        )
    except anthropic.BadRequestError as error:
        print(f"Result for {event.name} refused: {error.message}")
```